Replacing a whole contract clause is the last resort, allowed only if the counterparty's text is so distant from the team's position that small edits would read worse than a new draft, and the transmittal has to disclose it: "We've replaced §8.2 rather than marking it up because the changes were extensive." Smaller moves come first, rising from a word ("twelve (12)" → "twenty-four (24)") to a phrase, then a restructured subclause, then a sentence. Claude is given this sequence for Data Processing Agreement redlines by `dpa-review`, a privacy-legal plugin skill in Anthropic's claude-for-legal repository.